Arguments whose names end in `_wo` are the Anthropic Terraform provider's write-only arguments. After an import, they are where you supply secrets for vault credentials and for a deployment's GitHub repository, because secrets can't be imported. A skill's `file` blocks need the same attention, since skill files can't be imported either. Add both kinds of values to `generated.tf`, the configuration written by `terraform plan -generate-config-out=generated.tf`.